**Inline agents and outcome evaluations under WAG**

Inline agents and outcome evaluations are a special case in workload authorization grants (WAG), the beta Claude Managed Agents feature that lets an agent call an MCP server as itself. WAG normally gives each agent its own access token for each credential. An inline agent or an outcome evaluation receives no separate token and uses the one belonging to the session's agent.